An engineering manager inherits a quarterly plan with nine goals, each measured by lines such as "ship the new export feature" and "close the backlog tickets". He suspects the list is too long and measures the wrong thing.

The metrics-review skill in Anthropic's product-management plugin supports both suspicions. It works with OKRs, in which Objectives are qualitative goals and Key Results are the quantitative measures of whether they were met. The skill says not to have too many: 2-3 objectives with 2-4 Key Results each is plenty. It also says Key Results should measure outcomes, meaning user behavior and business results, and not outputs such as features shipped or tasks completed. His fix is to cut nine goals to two or three and restate each measure as a change in what users do or what the business gains.